# Worked Example: Predicting Tool Approval for a Pushed MCP Server

An organization running Claude Desktop on 3P in third-party mode pushes a file server to its users through `managedMcpServers`. That key, available since version 1.2581.0, holds an array of objects, each describing a remote (HTTP/SSE) or local (stdio command) MCP server. The app connects to this server, and its entry carries the `toolPolicy` below. The tool names are examples.

```json
"toolPolicy": {
  "read_*": "ask",
  "read_index": "allow",
  "write_file": "ask",
  "delete_*": "blocked",
  "delete_temp": "allow"
}
```

| Tool | Result | Reason |
| - | - | - |
| `read_index` | `allow` | An exact name takes priority on servers the app connects to. |
| `read_file` | `ask` | Only the wildcard `read_*` matches. |
| `write_file` | `ask` | The exact name sets it. |
| `delete_temp` | `blocked` | An exact name does not win over a `blocked` name like `delete_*`. |

Where the exact-name rule does not decide the matter, the strictest value applies.

In daily use, `read_index` is pre-approved everywhere except in Code, and it remains subject to Auto mode's safety check. Each call to `read_file` or `write_file` needs approval. If a scheduled task in the Claude tab calls `write_file` and nobody approves, the task skips the call after two hours. `delete_temp` is removed.

To turn this into a block-by-default policy, the organization would use `"*": "blocked"` plus exact `allow` names such as `read_index`.

Two groups of tools have a stricter condition for pre-approval: GitHub tools that cannot be undone, and Microsoft 365 tools that send or schedule. For those, `allow` requires an exact name set in MDM or the Admin Console.